An orchestra subscribes to a scheduling assistant built on Claude, and its librarian, stage manager and conductor each have a login. The developer considers registering each of them separately with Anthropic, or else writing the current person's ID into the orchestra's record before each call.

Neither is how Claude API user profiles work. A company gets a single profile, which stands for the company and not for the person a request comes from. Its `uprof_` ID goes in the `anthropic-user-profile-id` header for anyone at the orchestra.

When a request comes from one identifiable person, the developer can also set `metadata.user_id` on the Messages request to an identifier for them. That lets Anthropic tell apart requests from different people at one company. The field sits in the request's own `metadata` object. The user profile has a `metadata` field too, but that isn't the place for it. The identifier is optional.